Statement Auditor is a plugin listed in the Claude marketplace on claude.com. Its listing describes its job in one line: it "Audits pre-generated LP statements before distribution." The statements already exist when the plugin is applied, and the audit takes place before they are sent out. The marketplace page offers an "Add to Claude" link and lists what the plugin includes.